**Finding matters, codes and compliance findings from Claude**

Someone at a law firm may want Claude to locate a client or matter, go over billing guidelines and classification codes, total up time in a summary, check compliance findings that already exist, or see which timers are active. The connector in the Claude marketplace that supports all of these tasks is PointOne's. It works by opening to Claude the PointOne workspace of whoever is signed in, within that person's permissions, firm settings, ownership restrictions, and ethical walls.